Claude Opus 5.5, Claude Fable 5.1 and Claude Sonnet 5.6 lead in platform coverage for per-message effort, the Messages API beta that changes the effort level for later turns. Claude Opus 5.5 is on every platform's list. The other two each have a single omission: Microsoft Foundry (hosted on Azure) does not list Claude Fable 5.1, and the three-model Amazon Bedrock list, separate from `bedrock-runtime`, does not include Claude Sonnet 5.6.